The manager who signs off on an agent's maximum network access hears that programs started by an allowed shell get the shell's access too. She worries this undermines the automated check that sandbox settings stay within what she signed.

According to the ISSUES.md of the openshell-policy project in Anthropic's claude-quickstarts repository, it does not. In that project a person signs a ceiling, the most network access an agent's sessions may hold, and NVIDIA OpenShell's `openshell-prover` proves each sandbox policy allows nothing beyond it. OpenShell lets a process use a rule's endpoints when any ancestor is in the rule's `binaries`, but both policies in a proof are read that same way, so these containment proofs are unaffected. What changes is how a rule is written: listing a shell or an interpreter covers everything it starts.